**Q: `/dd-prep` just spits out a question list, correct?**

Questions are only one of three outputs. In the private-equity plugin of Anthropic's anthropics/financial-services repository on GitHub, the `/dd-prep` slash command prepares you for a diligence meeting or expert call, and its instruction to Claude reads: "Load the `dd-meeting-prep` skill and generate targeted questions, benchmarks, and red flags to probe."

Claude is therefore told first to load the `dd-meeting-prep` skill, and then to produce targeted questions for the meeting, benchmarks, and red flags worth probing. According to the repository's README, its agents draft analyst work product for review by a qualified professional, and every output is staged for human sign-off.